`GET /v1/organizations/spend_limit_increase_requests` lists the requests that Claude Enterprise members have made for a higher spend limit, and `GET /v1/organizations/spend_limit_increase_requests/{id}` retrieves a single one. Both belong to the Spend Limits API and work with an Enterprise Admin API key that holds the `read:spend_limits` scope. The requests arrive with the context that an admin needs in order to decide whether to approve or deny them.